**We run self-hosted Claude Managed Agents on Amazon Bedrock in AWS GovCloud. Can our sessions use async tools?**

Create those sessions without async tools. That guidance covers two setups of a self-hosted Claude Managed Agents server: Amazon Bedrock in AWS GovCloud, which is yours, and any server that sends model calls through a model gateway.

For teammates who run self-hosted servers in other configurations, async tools still work differently than they might expect from the hosted service. An agent with async tools on a self-hosted server makes each call itself instead of writing a script.